"On what day does last month lock?" asks a developer scheduling the month-end close job for a brewery group's Claude spend.

For Usage and Cost Analytics API reports by project and project tag, there is no such day. A past month's total for a claude.ai project, or for a tag value such as `CC-4410`, can still change, and no fixed date declares it final. Passing the arithmetic check doesn't settle it either: a month whose rows sum to the ungrouped total can change later.

The job should store each month's report as retrieved. On a later run, it requests that same month again and compares the new rows with the saved copy to see whether any changed. These reports are a beta feature of Claude Enterprise organizations with access to project tags.